**`organization.invites.create` and `organization.invites.list` (Anthropic TypeScript SDK, beta)**

`client.beta.organization.invites.create` creates an organization invite by sending POST /v1/organizations/invites, and it returns a `BetaOrganizationInvite`. `client.beta.organization.invites.list` sends GET /v1/organizations/invites and returns a `BetaOrganizationInvitesPage`. Both are beta methods on the SDK client `client`, and each accepts one argument, an object of request parameters written here as `{ ...params }`.

```ts
client.beta.organization.invites.create({ ...params }); // -> BetaOrganizationInvite
client.beta.organization.invites.list({ ...params });   // -> BetaOrganizationInvitesPage
```